**One customer's refresh died on a timeout and we had to stop refreshing them. We have hundreds more scheduled. Should those just carry on?**

Pause them. In Linked billing (Claude Platform OAuth beta), a timeout, a `5xx` response, or a dropped network connection can signal a fault at `auth.claude.com`, and continuing could cost you more customer connections. When one of those failures made you stop refreshing a customer:

1. Pause the refreshes for all your other customers.
2. Run a refresh for a single customer as a test.
3. Resume the others only once that test returns new tokens.

If the test gets `invalid_grant`, pick a different customer and test again. For any other result, leave the rest paused and handle the failure by its type, for example waiting out `retry-after` on a `429`.